**Key resource name** is the field where you paste a Google Cloud KMS key's full resource name when adding it as a customer-managed encryption key (CMEK) on Claude Platform. To reach it, click **Add key** under **Encryption keys** on the Claude Console's Data retention page and enter a **Display name**. If the dialog box asks for a provider, select **Google Cloud KMS** and click **Continue**. Before pasting, check that your key carries the **Organization label** that the dialog box shows. Clicking **Add** finishes the step.